**Default TTL vs. longer TTL for Claude prompt caching: numbers and syntax, please.**

TTL means time-to-live, the lifetime of a cache entry. For `cache_control` set on a content block in a Claude API request:

- `{ type: "ephemeral" }` with no `ttl` field gives the entry 5 minutes. This is the default.
- `{ type: "ephemeral", ttl: "1h" }` gives the entry 1 hour.

Here are both on system text blocks, as written for the TypeScript SDK:

```typescript
{ type: "text", text: "You are an expert on this large document...", cache_control: { type: "ephemeral" } }            // 5 minutes
{ type: "text", text: "You are an expert on this large document...", cache_control: { type: "ephemeral", ttl: "1h" } } // 1 hour
```

The `type` stays `"ephemeral"` in both cases. Adding `ttl: "1h"` is what extends the lifetime.